# Worked example: preparing a knowledge-wiki run with custom settings

A developer is about to run the knowledge-wiki quickstart from anthropics/claude-quickstarts, which builds a wiki from a corpus using Claude Managed Agents. She wants the analysts, the agents that answer from the wiki, on `claude-sonnet-5-5`, and she wants to choose where the run records are saved.

She first picks the right variable. `COOKBOOK_MODEL` would set the model for every stage, including the extractors and analyzers, which read the entire corpus and make up most of the cost. The single-stage overrides are `COOKBOOK_BUILD_MODEL` for the extractors and resolver, `COOKBOOK_CONSOLIDATE_MODEL` for the analyzers and organizer, `COOKBOOK_QUERY_MODEL` for the analysts, `COOKBOOK_LEAD_MODEL` for the lead agent, and `COOKBOOK_BASELINE_MODEL` for the baseline in "What it costs". Only the third matches her goal.

Next come the records. Without a setting, they land in `/tmp/knowledge_wiki-<uid>/runs/` under the system's temporary directory, readable only by her. The quickstart never puts records in the repository, as they contain the documents' contents, so she points `COOKBOOK_RECORDS_DIR` at a directory outside it.

```bash
export COOKBOOK_QUERY_MODEL=claude-sonnet-5-5
export COOKBOOK_RECORDS_DIR=...
jupyter lab distill_documents_into_knowledge_wiki.ipynb
```

In the notebook, `client.beta.memory_stores.create` returns a permission error. Managed Agents is in beta and on by default for API organizations, so she asks her organization's admin two questions: whether it was turned off, and whether her key was restricted.